Executor effort, the effort level of the model that runs the loop in a Claude advisor pairing, can affect how often that model consults its advisor. Anthropic observed this on SWE-bench Pro in measurements on earlier models. One pairing consulted on most tasks at the default effort and on few once effort was lowered. Its score then fell below that of the executor alone at default effort. If the consult rate for the advisor tool (beta) collapses after an effort reduction, restore the executor's effort.